**A tour of the Anthropic Python client: where tools, batches and files live**

New users of the Anthropic Python SDK often know the feature they want and have to hunt for its path on the client object. Three paths cover tools, batches and uploads.

| Need | Path |
| --- | --- |
| Run Python functions as tools automatically | `client.beta.messages.tool_runner(...)` |
| Submit a Message Batch | `client.messages.batches.create(...)` |
| Upload a file | `client.files.upload(...)` |

Only the first path contains `beta`. The tool runner is called with `max_tokens`, `model`, `messages` and `tools`. Entries of `tools` can be plain Python functions marked with `@beta_tool`, as in `tools=[get_weather]`. That decorator comes from `from anthropic import Anthropic, beta_tool` and builds the tool schema out of the signature and docstring. In the `get_weather(location: str) -> str` example, the docstring has `Args:` and `Returns:` sections and the body returns a string made by `json.dumps(...)`. The browser use tool and the computer use tool are also available from Python, and they run through the SDK toolsets.

Batch processing hangs off `client.messages`. Its `create()` method takes a list named `requests`. Each item pairs a `custom_id` identifier, such as `"my-first-request"`, with a `params` object, and `params` holds what a standard Messages API request would hold, for instance `model`, `max_tokens` and `messages`.

The `file` argument of `client.files.upload()` accepts three forms: a `PathLike` object such as `Path("/path/to/file")`, a `BinaryIO` file-like object, or a `(filename, content, content_type)` tuple, which suits raw bytes, as in `("file.txt", b"my bytes", "text/plain")`. On the async client the interface is exactly the same, and a `PathLike` has its contents read asynchronously with no extra code.